A chess club's opening-study coach is leaving the Claude Agent SDK, and its maintainer has a pile of new calls with no idea which comes first. In Claude Managed Agents (beta), the Python order is agent, environment, session, events.

```python
agent = client.beta.agents.create(
    name="chess-coach",
    model="claude-opus-5-6",
    system="You are a patient chess coach.",
)
environment = client.beta.environments.create(
    name="chess-env",
    config={
        "type": "cloud",
        "networking": {"type": "limited", "allow_package_managers": True},
    },
)
session = client.beta.sessions.create(
    agent={"type": "agent", "id": agent.id, "version": agent.version},
    environment_id=environment.id,
)
```

The session comes third because it refers to the agent's `id` and `version` and to the environment's `id`. Step four opens `client.beta.sessions.events.stream(session.id)` and sends input with `client.beta.sessions.events.send`.

The first two calls belong in setup code. The club creates the agent and the environment a single time, then reuses both for each member's new session.